Claude Fable 5.1 and Claude Fable 5.2 held most of their quality when effort was reduced on Anthropic's internal defect-search benchmark on Claude Managed Agents. Running alone, Claude Fable 5.1 posted a mean F1 of 0.847 at `high` ($716 USD per run), 0.839 at `medium` ($603 USD), and 0.829 at `low` ($527 USD). Claude Fable 5.2, measured before its release, lost 4.3 points from `high` to `low` and cost 37% less there. Claude Opus 5.5 alone dropped far more, from 0.850 to 0.489.